Which region goes in the form? A developer for a golf tee-time booking assistant types the one closest to her office, then stops to wonder whether it matters where Anthropic will reach the bucket from.

She is setting up customer-owned storage for Enterprise Frontier Safeguards, a beta feature of Claude Platform that keeps a workspace's Sealed Safety Data in a bucket in her own cloud account. For Google Cloud Storage, Anthropic recommends `us-east5`, since its reads and writes to the bucket come from `us-east5`. Any other region in the **Google Cloud region** list of the Claude Console's **Connect storage** dialog is allowed, but it can affect her network transfer costs.

To follow the recommendation, she sets `region` to `us-east5` in `provider_config` when registering through the Admin API, and passes `-var "region=us-east5"` to `terraform apply`.